**Boss wants a plugin count today, and our encryption key is offline**

*Bad timing! The customer-managed key for our Claude Enterprise organization is unavailable, and I was asked how many plugins we have. Do I tell her to wait?*

You can probably answer her today. Plugins API reads and lists normally still succeed during a key outage, so call the list endpoint as you usually would:

```
GET /v1/organizations/plugins
```

Only the five encrypted fields come back as `null`: `display_name`, `description`, `manifest_version`, `release_notes`, and `components`. Every other field keeps its usual value, so a count is within reach, while a report that needs descriptions or release notes has to wait for the key. "Normally" is not a guarantee, since these requests can also return `503` during the outage.